**Q: We already reach Claude models through a cloud provider and our own gateway. I assume the Office add-ins only work with a direct Claude account?**

That assumption is wrong, because Anthropic offers two access routes for Claude for Microsoft 365. An organization can access all four add-ins, for Excel, PowerPoint, Word and Outlook, with a Claude account. Alternatively, it can route traffic through an existing LLM gateway, where LLM stands for large language model, to Claude models running on a cloud platform. Anthropic names three such platforms: Amazon Bedrock, Google Cloud's Vertex AI and Microsoft Foundry. If your gateway leads to Claude models on one of those three, you can send the add-ins' traffic through it.